**Decision guide: how much customer data does the owner have?**

The lead-finder skill in Anthropic's Small Business plugin builds an Ideal Customer Profile, a description of the customers worth finding more of. By default it derives the profile from customers who already pay rather than from the owner's description. Its guide reasons that an owner describes aspiration while the data describes reality, and that the gap between them is usually important. How the method runs depends on how much data exists.

**Customer records are in QuickBooks, HubSpot or a CSV file.** Claude pulls every customer with revenue attached. From QuickBooks it takes the customer name, total revenue, first invoice date and average days to pay. From HubSpot it takes industry, size, source and deal cycle length. With an uploaded CSV, it works with whatever columns exist.

**There are about twenty customers and no CRM (customer relationship management system).** The method still works, but it runs by hand. Claude reads the twenty, asks the owner which five they would clone, and finds what those five have in common.

**There are fewer than about ten customers.** No statistical pattern exists yet, and the skill tells Claude to say so. In this case the profile is built from the owner's judgment instead. The guide adds a warning for this situation: "Do not dress up a hunch as analysis."